Python's built-in `next`, given a default of `""`, is a safe way to read the answer from a Claude Messages API response. The generator inside it walks the blocks in `response.content` and yields the text of those whose `type` is `"text"`. `next` takes the first one. When the response contains no text block, the expression evaluates to the empty string instead of failing.

```python
text = next((b.text for b in response.content if b.type == "text"), "")
```

Here `response` is the return value of `client.messages.create(...)` in the Anthropic Python SDK. Any text blocks after the first are not included.